`aws-actions/configure-aws-credentials@v4` is the action that the Claude Code Base Action README uses for OIDC authentication to AWS. It runs as a step before the one that runs Claude Code on Amazon Bedrock. The step takes `role-to-assume`, read from the secret `AWS_ROLE_TO_ASSUME`, and an `aws-region`, which is `us-west-2` in the README's example.

```yaml
- name: Configure AWS Credentials (OIDC)
  uses: aws-actions/configure-aws-credentials@v4
  with:
    role-to-assume: ${{ secrets.AWS_ROLE_TO_ASSUME }}
    aws-region: us-west-2
```